A broadcast technician who codes on the side plans to feed his own graphics and sound into Zoom meetings from a Windows program, and later to pull participants' streams out. He wants working samples and a sensible first one. The partner-built Zoom plugin's skill for the Zoom Meeting SDK for Windows lists SkeletonDemo, a minimal join-meeting example, as the place to start. For sending media in, SendVideoRawData sends custom video as a virtual camera and SendAudioRawData sends custom audio as a virtual mic. For pulling media out, GetVideoRawData subscribes to raw video streams, GetAudioRawData subscribes to raw audio streams, and GetShareRawData captures screen share content. Following the skill, he begins with SkeletonDemo to see a meeting joined, and then opens the two sending examples for his graphics and sound.